`commonroom_enroll_in_sequence` is the call that carries out enrollment in the Common Room plugin's compose-outreach skill. Claude passes it `contactIds` and the edited messages after one approval from the seller, which covers the contacts, sequence, sender and final snippets. The skill also has Claude say that this sends real outreach on the sequence's schedule. Requests with more than 10 contacts, or with a filter instead of names, are handed off to the contact-actions skill.